# Finding the `btgt_` value before detaching a Claude Tag Bundle

Before a Claude Tag Bundle can be detached from a Slack channel or workspace with the Claude API's beta Detach Bundle endpoint, the caller needs the Bundle Target's `btgt_...` identifier for `target_id`. There are two places to get it. It can be kept from the response of Attach Bundle, or, if it was not saved, it can be read from the response of List Bundle Targets.